To tell Claude which arguments a tool accepts, a Claude Messages API request describes them as an object: each argument appears under `properties`, and the mandatory ones are listed in `required`. For a tool that needs a city, the JSON looks like this:

```json
{"type": "object", "properties": {"location": {"type": "string", "description": "City name"}}, "required": ["location"]}
```

That object is the value of `input_schema`. Together with a `name` such as `get_weather` and a `description` such as "Get current weather for a location", it forms one entry of the request's `tools` array.